# Troubleshooting: Delete External Key fails on the Claude API

**Symptom.** A call to the beta Delete External Key endpoint of the Claude API, `DELETE /v1/organizations/external_keys/{external_key_id}`, returns an error instead of HTTP 200, and the external key config has not been deleted.

**Where to look.** The HTTP status alone does not identify the failure. Codes specific to this endpoint appear inside the response body, at `error.details.error_code`. Print the body and read that field before changing anything.

**Endpoint-specific codes.** Delete External Key has two of them, and each is paired with one HTTP status:

| Value of `error.details.error_code` | HTTP status |
|---|---|
| `external_key_in_workspace_policy` | 400 |
| `sandbox_egress_restricted` | 403 |

A 400 response whose body carries `external_key_in_workspace_policy` and a 403 response whose body carries `sandbox_egress_restricted` are therefore the two cases that a client can match by name.

**When neither code appears.** Every method of the Claude API can also return the general HTTP errors, and Delete External Key is no exception. A handler that recognizes only the two codes in the table will miss those failures, so give it a fallback branch that reports the status and the body.

**A precondition to check.** The endpoint refuses to delete a config that is still in use: while even one workspace references the external key config, the request is rejected. Sending the same request again will not help as long as that reference exists. Confirm that no workspace in the organization still points at the config, and then repeat the delete.